**Handing a terminal conversation to Claude Desktop**

A developer partway through a Claude Code CLI session may want to carry on in the graphical Claude Desktop app. For Claude subscribers, the handoff saves the session, launches it in the app, and ends Claude Code in the terminal. People signed in through a Claude Console account or an API key get a question first, with choices such as a copy of the current session or a new one. Both paths start from the same command, `/desktop`, which has version and platform requirements and can't be used with third-party providers or in Claude apps gateway sessions.